**Will an old signer still be traceable?**

A film-festival submissions site saves the signed log snapshots it receives. Its developer considers keeping screenshots of Anthropic's key list, fearing that a key will vanish from it once it stops signing.

The screenshots are unnecessary for that purpose. In the beta Access Transparency transparency log, those snapshots are checkpoints, and Anthropic's published key fingerprints table lists every key that signs them. Retired keys stay in the table together with their service dates. A key behind an old checkpoint can still be compared with its published fingerprint, and the dates show when it was in service.

The API behaves similarly in a planned rotation: earlier keys stay in `log_keys`, so a checkpoint saved before the rotation keeps verifying. Do keep the checkpoints themselves, because the API never serves historical ones.